Once a day is the minimum cadence for checking your organization's Access Transparency transparency log (beta) with Anthropic's verifier, and once an hour is a reasonable choice. The scheduled job has to supply its Compliance Access Key through the environment, because no flag or file can carry the key. Export it as `ANTHROPIC_COMPLIANCE_ACCESS_KEY`, then have the scheduler call the `run` command of `axt-verify` with your organization UUID and a path for the state file:

```bash
export ANTHROPIC_COMPLIANCE_ACCESS_KEY="<your Compliance Access Key>"
axt-verify --org <organization UUID> --state <state file path> run
```